On-call engineer Dmitri wants more reasoning from Claude Code during tonight's outage without changing tomorrow's default. Several ways of setting the effort level, which controls how much Claude reasons, last for one session only:

- Launch with the flag: `claude --effort high`.
- Press `Shift+Up` or `Shift+Down` in the prompt input to move to the next higher or lower level.
- In a Remote Control session, use the effort control on a connected phone or browser (v2.1.234 or later).

The shortcuts have conditions. With a Claude subscription or Anthropic API key, they need v2.1.311 or later in a session that fetches feature flags. On cloud providers, they need v2.1.354 or later, with Fable 5.1 or later or version 5.5 or later of Opus, Sonnet, or Haiku, and `CLAUDE_CODE_DISABLE_EXPERIMENTAL_BETAS` not set. They aren't available through a Claude apps gateway.